A help desk vendor sent a week of tickets to Claude for bulk categorizing, and the job has finished. Now each answer must be written back to the right ticket, and tickets that got no answer must be flagged.

For the Message Batches API, Claude's asynchronous processing of Messages API requests, the Python SDK reads outcomes by iterating `client.messages.batches.results`. Every result carries the `custom_id` set on the original request, so labeling requests by ticket makes matching direct. The outcome is in `result.result.type`, which is `"succeeded"`, `"errored"`, `"canceled"` or `"expired"`.

```python
for result in client.messages.batches.results(message_batch.id):
    if result.result.type == "succeeded":
        print(result.custom_id, "has an answer")
    else:
        print(result.custom_id, result.result.type)
```

A `"succeeded"` result is where the vendor finds Claude's message, at `result.result.message`. The other three types identify the tickets to flag.